**Two packages cover vault parameters in the Anthropic Java SDK**

A program that creates a Claude Managed Agents vault (the beta container for MCP server credentials) and then rotates an OAuth credential in it imports from two places. The class for the vault itself, `VaultCreateParams`, comes from `com.anthropic.models.beta.vaults`. For `CredentialCreateParams`, `CredentialUpdateParams` and every `BetaManagedAgentsMcpOAuth*` parameter class, the package to import from is `com.anthropic.models.beta.vaults.credentials`.

```java
import com.anthropic.models.beta.vaults.VaultCreateParams;
import com.anthropic.models.beta.vaults.credentials.BetaManagedAgentsMcpOAuthRefreshParams;
import com.anthropic.models.beta.vaults.credentials.BetaManagedAgentsMcpOAuthRefreshUpdateParams;
import com.anthropic.models.beta.vaults.credentials.BetaManagedAgentsMcpOAuthUpdateParams;
import com.anthropic.models.beta.vaults.credentials.CredentialUpdateParams;
```